The address api.pagespool.com is what the component called Pagespool for 3D Terrain connects to. That component is one half of a pair, and its companion is 3d-terrain-design-for-games. Both come in a single Claude marketplace plugin for bringing real mountains, islands and canyons into games, listed under the name 3D Terrain Design for Games.